The `helm upgrade` for a settings edit has just finished on the cluster that hosts a pharmacy chain's shift-scheduling agent, and the on-call engineer is ready to close the ticket.

Two steps remain for self-hosted Claude Managed Agents on Kubernetes. First restart the servers, then check the result:

```bash
kubectl -n cma-server rollout restart deployment -l anthropic.com/role=server
kubectl -n cma-server rollout status deployment -l anthropic.com/role=server --timeout=5m
```

Suppose the status check fails while the agent still answers requests. That is no reason to wait until morning. If the new servers can't start, the old servers keep the old settings only until they restart. A failed rollout should be fixed right away, and the ticket stays open until the status command reports success.